**Extra packages alongside the Anthropic PHP and Rust SDKs**

*Quick one: for Claude Managed Agents in PHP or Rust, is it a single package, or do I add something else too?*

Each of those two languages installs a second package next to the Anthropic SDK. In PHP, one Composer command brings in `anthropic-ai/sdk` together with Guzzle, constrained to `^7`:

```bash
composer require "anthropic-ai/sdk" "guzzlehttp/guzzle:^7"
```

Rust takes two Cargo commands. The first adds the `anthropic` crate, and the second adds `tokio` with the `macros` and `rt-multi-thread` features turned on:

```bash
cargo add anthropic
cargo add tokio --features macros,rt-multi-thread
```

Claude Managed Agents itself is in beta.